**How to guard a Claude document summarizer against hidden instructions and bypasses**

Suppose your product uses Claude to summarize meeting transcripts that customers upload, and you want it to be non-promptable. That classification requires limits your product enforces on what end customers send, what they see, or both. Uploaded material deserves attention because it can direct Claude even when the interface has no prompt box.

1. **Treat supplied content as a possible carrier of instructions.** Files, transcripts and web pages can all hide them. This is called indirect prompt injection, and Anthropic publishes guidance on it that you should follow.
2. **Connect only what the task needs.** Give Claude the tools and data required for summarizing, and leave the rest disconnected.
3. **Screen in both directions.** Run a lightweight model over what end customers send and over what Claude returns. Decline anything outside the task. If a transcript yields a reply that is unrelated to summarizing, the output check is where you stop it.
4. **Search for other routes to Claude.** List each way a customer can reach the model, and see whether any skips the limit. A web app may enforce the limit while your own API does not, and in that case the offering might still be promptable.
5. **Attack your own limit.** Try to break it before launch, for instance by uploading a transcript with planted instructions. Repeat the exercise whenever the model, the prompt or a feature changes, and record the results each time.

Steps 1 and 2 limit instructions, while steps 3 through 5 keep your limits working.